To prepare spliced and unspliced counts for RNA velocity with veloVI, the scvi-tools skill in Anthropic's bio-research plugin filters and normalizes the data first and computes moments afterwards, the latter for comparison with scVelo. Both steps use scvelo, imported as `scv`. Filtering and normalization come from `scv.pp.filter_and_normalize(adata, min_shared_counts=20, n_top_genes=2000)`, and the moments come from `scv.pp.moments(adata, n_pcs=30, n_neighbors=30)`.